**Fixing a typo by hand in a file Claude has read**

Mei is a data analyst working on a reporting script with Claude Code. Claude read the script twenty minutes ago, and she has just spotted a misspelled column name. She could fix it in her editor in seconds, but she hesitates, thinking that any change to the file will make the next response slow and costly.

She can go ahead. Claude Code's prompt cache works by exact matching on the prefix, which is the start of each request, and there is no per-file caching. When Claude read the script, a copy of its text became part of the conversation. Editing the source file doesn't change that copy, so the cached prefix stays intact and the next request still reads it from the cache.